The AWS CLI and an SDK are the two things to set up first when using Claude through Amazon Bedrock. The initial steps are to install and configure the AWS CLI and to install an SDK. Authentication and client creation are implementation steps that come after this setup. The ordering is recorded in the evaluation log of the Claude Cookbook guide "Retrieval augmented generation", published July 2, 2024.